Losing the option of HIPAA readiness is a side effect to weigh before Anthropic records your organization as one that doesn't process protected health information (PHI). Once that record exists, HIPAA readiness is ruled out for the organization. The record is one of two prerequisites, and accepted terms are the other, for the Enterprise Frontier Safeguards (EFS) beta on Claude Platform on AWS. Companies that hold a Business Associate Agreement (BAA) together with Legacy Zero Data Retention (ZDR) must not make the PHI confirmation for their current organization; EFS goes in a new one.